# Timeline: the life of a Slack channel in Claude Tag

The Claude API's five beta, organization-level Slack Channels operations for Claude Tag each fit a stage of a channel's life.

**Stage 1: setup.** A channel becomes set up in one of three ways: in claude.ai, by Claude's first use in it, or by a Set Up request, which is POST `/v1/organizations/claude_tag/slack_channels`. That request returns the channel and its identifier. Sent for a channel that is set up already, it returns the existing channel, which makes it repeatable.

**Stage 2: reading and changing.** List is GET `/v1/organizations/claude_tag/slack_channels`. Get and Update both address one channel at `/v1/organizations/claude_tag/slack_channels/{id}`, the first with GET and the second with POST.

**Stage 3: removal.** Remove is DELETE `/v1/organizations/claude_tag/slack_channels/{id}`. Some channels cannot pass this stage: the request returns 400 for a group direct message, and also for a channel that holds configuration this API does not manage. A channel for which `enabled` resolves to `true` needs `enabled` set to `false` on it beforehand.

**Stage 4: just after removal.** The old identifier returns 404 as soon as the Remove request returns. A second removal with that identifier therefore gets 404.

**Stage 5: a possible new setup.** The channel's own `enabled: false` was deleted along with the rest of its settings, so the channel goes back to inheriting. The next time Claude uses the channel, it can be set up again, and it then has a new identifier. For this reason removal is not a way to keep Claude out of a Slack channel.